**Q: I run Snapchat ads for a small brand and someone told me there's a Claude plugin for that. What is it, and what does it cover?**

You are probably thinking of Snapchat Ads – Automations.app, a plugin listed in the Claude marketplace on claude.com. According to its listing, it packages 12 Snapchat Ads skills. Together they cover campaign planning, vertical creative, targeting, pacing, Snap Pixel and Conversions API QA, reporting, testing, and optimization. Each skill has its own name and job; snapchat-ads-campaign-planning, for example, turns a business goal into a campaign brief, while snapchat-ads-creative-direction works on hooks and scripts. The marketplace page has an "Add to Claude" button.